**Another tool opened a tab: can its result report that?**

No. Even if a custom tool in your application changes the browser's tabs, its `tool_result` can't hold the tab report, because that block is valid solely on replies to member calls of `browser_toolset_20260801`. Failed member calls are excluded too, and a successful one takes a single report rather than two. The block in question is `browser_state`, one of three content types, with `text` and `image`, that the Claude API's browser use tool accepts in member results. Violations come back as `invalid_request_error`.